**Q: I route requests across five Claude models. Are thinking behavior and effort defaults uniform, or do I need per-model handling?**

They differ in two ways:

| Model | Thinking | Default effort (Claude API) |
| :--- | :--- | :--- |
| Claude Fable 5.2 | Adaptive (always on) | `high` |
| Claude Mythos 5.2 | Adaptive (always on) | `high` |
| Claude Opus 5.6 | Adaptive (always on) | `medium` |
| Claude Sonnet 5.6 | Adaptive (always on) | `medium` |
| Claude Haiku 5.5 | Adaptive | `medium` |

Adaptive thinking lets the model decide how much to think, steered by the effort parameter. Claude Haiku 5.5 is the only one of the five without the "always on" label. A request that leaves effort unset runs at `high` on Fable 5.2 or Mythos 5.2 and at `medium` on the other three.